The web Client View quick start in the Zoom plugin's `build-zoom-meeting-sdk-app` skill (anthropics/knowledge-work-plugins) loads version 3.1.6 of the Zoom Meeting SDK from the CDN. Five vendor scripts, react, react-dom, redux, redux-thunk and lodash, come first, and the SDK script follows. Client View is the full-page Zoom interface.

```html
<script src="https://source.zoom.us/3.1.6/lib/vendor/react.min.js"></script>
<script src="https://source.zoom.us/3.1.6/lib/vendor/react-dom.min.js"></script>
<script src="https://source.zoom.us/3.1.6/lib/vendor/redux.min.js"></script>
<script src="https://source.zoom.us/3.1.6/lib/vendor/redux-thunk.min.js"></script>
<script src="https://source.zoom.us/3.1.6/lib/vendor/lodash.min.js"></script>
<script src="https://source.zoom.us/3.1.6/zoom-meeting-3.1.6.min.js"></script>
```